# Comparing defaults for files, repositories and memory stores in `anthropic_beta_deployments`

The `anthropic_beta_deployments` data source of the Anthropic Terraform provider (public beta) reports, under `items.resources`, what is attached to the sessions that each Claude Managed Agents deployment creates. Several of these read-only attributes have documented defaults, and the defaults differ by resource type.

| Resource | Attribute | Meaning | Default |
|---|---|---|---|
| `file` | `mount_path` | Mount path in the container | `/mnt/session/uploads/<file_id>` |
| `github_repository` | `mount_path` | Mount path in the container | `/workspace/<repo-name>` |
| `github_repository` | `checkout` | Branch or commit to check out | The repository's default branch |
| `memory_store` | `access` | Access mode for the mounted store | `read_write` |

Files and repositories both have a `mount_path`, but the defaults are built from different values. A file's default path ends in its `file_id`, the ID of a previously uploaded file. A repository's default path ends in the repository name, and the repository itself is identified by `url`, its GitHub URL.

Only the repository has `checkout`, which comes in two nested forms. The `branch` form holds a `name` string with the branch name. The `commit` form holds a `sha` string, which is the full commit SHA to check out.

For a memory store, the setting with a default is `access`, and it has two available values. `read_write` is the default, while `read_only` mounts the store as a read-only filesystem.